**What is the `managed-agents/mcp-server-typescript` project in the claude-quickstarts repo?**

That directory of the anthropics/claude-quickstarts GitHub repository holds the "MCP server (TypeScript) × Claude Managed Agents" quickstart. It is a Model Context Protocol (MCP) server that exposes Managed Agents session primitives as tools. Its README describes it as a thin wrapper around the Claude Managed Agents Sessions API, which lets Claude Desktop, Claude Code or claude.ai start and chat with the agents already in your workspace as if they were tools. The server offers nine tools. Eight map 1:1 to Managed Agents endpoints, and the ninth, `wait_for_idle`, is a shim from SSE streaming to request/response.